The Figma plugin that Anthropic growth marketer Austin Lau built with Claude Code turns pasted headline copy into ad variants. He specifies the frame of the creative and pastes all the headline variations just once from a Google Sheet. One click then generates dozens of ad variants. In Austin's words, "with the click of a button, the Figma plugin will create all the different permutations for that single image."